**The page for our Azure subscription in Anthropic's Verification Portal shows some status I don't recognize. What's it supposed to say, and where do I look next?**

A successfully linked cloud account shows the status **Linked** on its page. That holds for an Azure subscription, an AWS account, or a Google Cloud project, and it's what you should see after clicking **Verify** and then **Done**.

For any other status, or for an error message, go to the Linked cloud accounts troubleshooting page at https://platform.claude.com/docs/en/manage-claude/linked-cloud-accounts/troubleshooting. It matches what you see in the portal to its fix, so note the exact wording of the status before you open it.